**I assumed the NetSuite SuiteCloud plugin for Claude only handles SuiteScript code. Is that all it covers?**

No, SuiteScript is one area among several. The NetSuite SuiteCloud plugin on the Claude marketplace includes skills that support key areas of SuiteCloud development, and its listing names eight of them: SuiteScript, SDF, UIF SPAs, security, permissions, documentation, modernization and SAFE Guide best practices. The list is introduced with "such as", so these are given as examples of the areas the skills address rather than as a closed set. Some of them concern what gets built, like SuiteScript and UIF SPAs, while others concern how it is built and kept up, like security, permissions, documentation and modernization.